To hear what is in your inbox, what your calendar holds before a meeting, or the gist of a thread, you can ask Claude out loud without leaving the conversation. Claude reaches Gmail, Google Calendar, Google Docs, Slack and other tools you have connected, under the same plan limits as typed chat: one connected tool on Free, more on paid plans. Expect a brief wait when several tools run together, and be aware that some results can't be displayed on screen. This is how connected tools behave in Claude's voice mode.